A token typed into a user message or system prompt in Claude Managed Agents does not vanish after the turn. It remains readable via the API for as long as the session lives, and it is carried into compaction summaries as well. Secrets belong in a vault `environment_variable` credential (cloud environments; not yet supported in self-hosted sandboxes) or on your host behind a custom tool, never in prompt text. The persistence comes from the session's event history, which `events.list()` returns.